The Productboard connector for Claude, which links Claude to the Productboard product management platform, includes these tools for creating, reading, editing and searching documents:

```
documents_create_document
documents_get_document
documents_edit_document
documents_replace_document_content
documents_search_product_documents
documents_get_document_guide
```

All six belong to the group of 13 tools whose names begin with `documents_`, out of the 24 tools shown in the connector's Claude marketplace listing.